**Q: Date filtering on the remote session list: Unix timestamps or something else?**

Use RFC 3339 timestamps. The Compliance API endpoint for remote sessions (cloud sessions such as Cowork on claude.ai web or mobile, available to Claude Enterprise organizations) bounds results with `created_at` range parameters. Four operators exist: `gte`, `gt`, `lt` and `lte`. This request lists sessions created on or after June 1, 2026, up to 100 per response:

```bash
curl --fail-with-body -sS -G \
  "https://api.anthropic.com/v1/compliance/apps/sessions/remote" \
  -H "x-api-key: $ANTHROPIC_COMPLIANCE_ACCESS_KEY" \
  -H "anthropic-version: 2026-10-21" \
  --data-urlencode "created_at.gte=2026-06-01T00:00:00Z" \
  --data-urlencode "limit=100"
```

The key in `x-api-key` is a Compliance Access Key with the `read:compliance_user_data` scope. The range applies to when each session was created, not to its latest activity.